A person or model reading the `<sandbox_violations>` block from the Anthropic Sandbox Runtime benefits from knowing why a host was refused and what to try instead. The explanation can reach two audiences: the violation line carries it, and the sandboxed client receives it as the status phrase of the `403` response to its CONNECT. To supply it, the ask callback passed to `SandboxManager.initialize` resolves to `{ allow: false, reason: '...' }`, on a release where `SandboxManager.askCallbackDenyReason` is `true`.

```typescript
await SandboxManager.initialize(config, async ({ host, port }) => {
  if (await userApproves(host, port)) return true
  return SandboxManager.askCallbackDenyReason
    ? { allow: false as const, reason: `${host} was not approved for this session` }
    : false
})
```